**Q: I'm about to run the Claude Cookbook notebook on the memory tool. What does Claude actually do in the first session?**

It reviews buggy Python code. In Session 1 of the Claude Cookbook tutorial "Memory & context management with Claude Sonnet 4.6" (published May 22, 2025), the model `claude-sonnet-4-6` is given a multi-threaded web scraper whose result count is inconsistent across runs. The memory tool (`memory_20250818`), which lets Claude keep files under `/memories` between conversations, is enabled. In the recorded run, Claude flagged both appends in `scrape_urls()` as not thread-safe:

```python
if "error" in result:
    self.failed_urls.append(result["url"])  # NOT THREAD-SAFE
else:
    self.results.append(result)  # NOT THREAD-SAFE
```

Claude diagnosed these as a race condition, meaning that several threads modify shared lists without synchronization.